**Q: We're standardizing on claude-mythos-5-1 and claude-fable-5-2. Can we use client-side fallback with them, and what else is on the list?**

Both are supported. Client-side fallback, the SDK middleware that retries a refused request on models you list, is in beta and supports twelve Claude models:

| Family | Model IDs |
|---|---|
| Fable | `claude-fable-5`, `claude-fable-5-1`, `claude-fable-5-2` |
| Mythos | `claude-mythos-5`, `claude-mythos-5-1`, `claude-mythos-5-2` |
| Opus | `claude-opus-5`, `claude-opus-5-5`, `claude-opus-5-6` |
| Sonnet | `claude-sonnet-5-5`, `claude-sonnet-5-6` |
| Haiku | `claude-haiku-5-5` |

A retry sends your original settings, and a fallback model might not accept all of them, which makes the retry fail with a 400 error.